**Meeting minutes: reusing the sign-on server for agent tokens**

*Topic.* The company's OAuth authorization server already issues single sign-on tokens for its self-hosted Claude Managed Agents deployment. The team wants the same server to accept workload authorization grants, the JWTs that the deployment signs and trades for MCP server access tokens.

**1. Audience separation.** Omar noted that sharing the server adds a duty. He will get the `audiences` of the deployment's `auth.issuers` entry and make sure that no agent's token carries them. An MCP server could otherwise call the deployment's API.

**2. Client registration.** A client is registered only when the authorization server requires one, and ours does. Agreed settings:
- `private_key_jwt` under the deployment's key set
- an ID other than the deployment's issuer URL
- the JWT bearer grant type and nothing else
- assertions whose `aud` is our issuer URL and whose `exp` is 150 seconds after `iat`, with each `jti` accepted once

**3. Metadata.** Lena will add the JWT bearer grant type to `grant_types_supported` in our OpenID Connect metadata (RFC 8414 metadata would also do). She will confirm the exact `issuer`, an `https` `token_endpoint` without a query, and no redirect. Our token endpoint is on a private address, so it must keep the issuer URL's host.

**4. Possible move to Keycloak.** This open-source server has no `typ`, `agent_id`, or `resource` check, yet it is the single server that may accept grants without them. The guide "Set up Keycloak for workload authorization grants" covers the gaps and replaces trust steps 1 to 6, which include items 1 to 3 above. Step 7, giving our details to the operator, would remain.